# Worked example: one Claude Code 2.1.336 session from startup to chart

Priya opens Claude Code 2.1.336, released December 3, 2026, to mock up a dashboard. Four changes from that release shape her session.

**Startup.** Her shell alias passes `--add-dir` for a scratch folder she no longer wants included. At the trust prompt she answers No. Earlier versions exited at this point; 2.1.336 in most cases starts the session without that directory, and hers starts. Had she wanted to quit, Esc would have done it.

**Choosing a model.** She types `/model`. The release changed this list to omit retired models, with one exception: a retired model still appears if it is the one in use.

**Finding earlier work.** She asks Claude for the artifact she had open recently. The Artifact tool's list gained the time the user last opened each artifact in 2.1.336, which is what lets Claude locate it.

**Drawing a placeholder chart.** No real figures exist yet, so she asks for a bar chart with invented numbers. The bundled dataviz skill was updated to mark charts drawn from made-up values as simulated, on the chart itself, and to keep each bar's end label to a single number.

**Stepping away.** An in-process agent teammate is working on the page layout when Priya leaves her desk, and it raises a permission prompt. Because 2.1.336 added answering such a prompt from Remote Control, she approves it there instead of walking back to the terminal.